# How to test Claude Code GitHub Actions after switching to Amazon Bedrock

Claude Code GitHub Actions calls the Claude API by default. Setting `use_bedrock: "true"` on the `anthropics/claude-code-action` step sends inference through your AWS account instead. Once the cloud trust configuration, repository secrets and workflow file are in place, run a first test.

**1. Review the action step.** This version authenticates to GitHub with a custom GitHub App token produced by an earlier step whose id is `app-token`:

```yaml
- uses: anthropics/claude-code-action@v1
  with:
    github_token: ${{ steps.app-token.outputs.token }}
    use_bedrock: "true"
    claude_args: '--model us.anthropic.claude-sonnet-4-6'
```

The `us.` prefix is a cross-region inference profile. Use the prefix for the region group where you granted model access.

**2. Decide whether to limit the run.** To bound how long a run lasts and what it costs, add `--max-turns` to the `claude_args` string that already holds `--model`. The option is not specific to Bedrock. It works the same way with Google Cloud's Agent Platform and Microsoft Foundry.

**3. Trigger the workflow.** Open an issue or pull request and post a comment that mentions `@claude`.

**4. Watch the run.** Go to the repository's Actions tab and follow the workflow as it executes.

**5. Read the answer.** Claude responds with a comment on the issue or pull request where you mentioned it, so return to that thread.

On a public repository, any user's comment containing the trigger phrase starts the workflow. The credential steps run before the action checks the commenter's write access, which leaves audit-log entries and consumes Actions minutes. Add a step that verifies write access ahead of the credential steps to avoid those runs.